An agent working inside an NVIDIA OpenShell sandbox may see a request fail with `policy_denied`, may run into a mention of `policy.local`, or may find that a narrow proposal for network policy is needed. Any one of these three cases is a trigger for the same skill. That skill is named `openshell-policy-advisor`, and the heading in its SKILL.md is "OpenShell Policy Advisor".